# An extra step for deployments whose key may have leaked

While drafting an upgrade checklist, the lead developer of an event-ticketing assistant remembers that a colleague once pasted the server's encryption key into the wrong chat channel. The team swapped in a new key back then and considered the matter closed.

For self-hosted Claude Managed Agents, that history adds a line to the checklist. If the deployment's encryption key was ever rotated because it might have leaked, the signing key should be replaced during the upgrade. The signing key is a separate key from the encryption key that was rotated, and the step applies on Kubernetes and Docker Compose alike.

Timing is specific. The checklist now reads:

1. Stop running work.
2. Back up the database without errors.
3. Replace the signing key.
4. Start the new release.

The trigger for step 3 is a rotation prompted by a suspected leak.